A team without a written AI policy would have to explain its governance verbally if something went wrong, which is why Claude offers to draft one at the end of setup for the ai-governance-legal plugin. Where no impact assessment template exists, the offer is to build one from scratch in fifteen minutes. Other proposed first tasks are reviewing a queued vendor AI agreement and triaging the use cases raised in the interview, each with a risk tier and impact assessment checklist. These proposals come from the cold-start-interview skill in anthropics/claude-for-legal.